**Q: Are there existing Anthropic agreements that change which organization EFS should go in?**

One combination does. If a company has both a Business Associate Agreement (BAA) with Anthropic and Legacy Zero Data Retention (ZDR), it should use Enterprise Frontier Safeguards (EFS) on Claude Platform in a new organization rather than the one it has today. Such a company also must not confirm that its current organization is free of protected health information (PHI). That restriction covers both routes: the confirmation in the Verification Portal (portal.anthropic.com) and a confirmation given through the Anthropic account team. Check whether both agreements apply to you before you accept the EFS terms.